Runners ask a marathon information bot questions and read the answer while it is still arriving. The developer searches the end of the event stream for an explanation of prompt cache misses and finds none. With cache diagnostics on the Claude API, the full `diagnostics` field arrives on the `message_start` event. The Python SDK also exposes it on the final message, after the text has been iterated:

```python
def follow_up(client, system, messages, previous_id):
    with client.beta.messages.stream(
        model="claude-opus-5-6",
        max_tokens=1024,
        cache_control={"type": "ephemeral"},
        system=system,
        messages=messages,
        diagnostics={"previous_message_id": previous_id},
    ) as stream:
        for text in stream.text_stream:
            print(text, end="", flush=True)
        r2 = stream.get_final_message()
    return r2.diagnostics
```

`client` is an `anthropic.Anthropic()` instance, and `previous_id` is the `id` of the prior response, whose request also included `diagnostics`. A `cache_miss_reason` of `None` means the comparison was still pending. The feature is stable, including on Claude Models on Google Cloud (Anthropic managed).